A caller with clear access rights can still be denied when its request passes through a proxy or a forwarding service account, because the receiving system sees that last hop's identity rather than the original caller's. Changing grants should wait until the receiver's own log has shown which principal, meaning which identity, really arrived with the request. Anthropic's claude-tag-oncall plugin gives this guidance in the checklist used by its `incident-investigate` skill.